**Which MCP request a concurrency limit must skip**

A Model Context Protocol server SDK may enforce a general limit on how many requests run at once. Push subscriptions do not fit such a limit, since each one stays in flight until cancellation and does not finish like an ordinary call. SEP-3415, the Events extension proposal created 2026-10-05, therefore makes it a MUST for server SDKs to leave one method out of that cap: `events/stream`.